`sys.argv[1]` supplies the task in the Python entry point of the Claude API orchestration mode example, an agent loop that fans substantive work out to parallel subagents. When the script is started with no argument, it falls back to a built-in prompt requesting a thorough review of the current directory.

```python
task = (
    sys.argv[1]
    if len(sys.argv) > 1
    else "Explore the current directory, then give a thorough review: what it does, "
    "code-quality issues, and concrete improvements."
)
```